Rafael saved his declaration in the Claude developer portal and expected his translation connector's listing to show its new label straight away. He had declared support for Enterprise Managed Auth, which lets organizations on Claude Team and Enterprise plans connect their users without OAuth consent screens. The connector directory labels listings marked as supporting it **Auto-connect**.

Saving the declaration doesn't guarantee an immediate mark. Anthropic may review any declaration before marking the listing. The review always happens when the server's metadata doesn't list the ID-JAG grant profile. ID-JAG stands for Identity Assertion JWT Authorization Grant, the basis for the signed assertion that Claude presents to the authorization server. Rafael inspects his metadata, finds the profile missing, and knows a review is certain. His listing must also be Verified, since Anthropic marks only those.